The account-closure export is the data export that Anthropic emails when a personal Claude account closes. It can be incomplete: some newer chats, or the messages within them, may be missing. For that reason users should run their own export before the account closes, using "Export data" under Settings > Privacy on the web app or Claude Desktop.